**`tools` array for a background agent that only needs the final answer?**

*Claude Messages API. Web search on, raw search content out of the response. JSON please.*

```json
{
  "tools": [
    {
      "type": "web_search_20260318",
      "name": "web_search",
      "response_inclusion": "excluded"
    }
  ]
}
```

Check the `type` string. `response_inclusion` requires `web_search_20260318` or later, and the two earlier versions, `web_search_20250305` and `web_search_20260209`, don't accept it.

The value `"excluded"` drops nested search call and result pairs once a completed code execution call in that response has consumed them. Results of direct searches, and of code execution calls that paused before completing, are still returned in full. Token usage doesn't change.